**Four mistaken beliefs about a Linked billing customer's access token**

In Linked billing, a feature of the Claude Platform OAuth beta, each linked customer has an OAuth access token that can bill that customer and no one else.

**"Every app that bills customers should use these tokens."** They are meant for code that you don't fully control and that calls Claude for a single customer, such as an agent's sandbox or a single-tenant deployment. There, a bug or leak can charge only that one customer. An app whose customer-billed requests all leave from its own back end doesn't need them and bills customers as its operator service account.

**"The token goes alongside my usual key."** It replaces your operator service account's credential. Over HTTP, send it as a bearer token in the `Authorization` header and leave out `x-api-key`. Calls to `/v1/messages` and `/v1/chat/completions` are billed to the customer on the strength of the token alone, so neither `billing_policy` nor the `anthropic-user-profile-id` header is needed.

**"It works anywhere on the Claude API."** It is accepted on `/v1/messages`, `/v1/chat/completions`, `/v1/messages/count_tokens` and the Models endpoints, and nowhere else. Any other request goes out under the operator service account, as does any request whose cost you cover.

**"Any Messages request can be charged to the customer."** Billable code execution is an exception. A request that uses it can't bill a customer, so it must carry your operator service account's credential even when its endpoint is one that accepts customer tokens.